**Q: My understanding is that Claude can only view time off in BambooHR, and I'd still have to log in to approve anything. Is that right?**

That is mistaken. The BambooHR listing in the Claude marketplace says that Claude can submit time off requests and approve them, in addition to reading time off information. On the reading side, Claude can check who is out this week and how much PTO (paid time off) a person has left. The listing names clearing a backlog of time off requests as one of the uses of the connection. Submissions and approvals, like every other request, run as the BambooHR user who connected and under that account's access.